**Starting every dispatched session the same way**

When all the background sessions you are about to launch in Claude Code should share a permission mode, model, effort level, or subagent, set those choices once as you open agent view, which is in research preview. The effort values match those of the top-level `--effort` flag, so `ultracode` is allowed:

```bash
claude agents --effort ultracode
```

The four flags that work this way are `--permission-mode`, `--model`, `--effort`, and `--agent`, and together they are called dispatch defaults.